**Define tools: status and prerequisites**

Defining tools for Claude is marked stable on each platform that lists it:

- Claude API
- Amazon Bedrock
- Amazon Bedrock (bedrock-runtime)
- Claude Platform on AWS
- Claude Models on Google Cloud (Anthropic managed)
- Claude Models on Google Cloud (Google managed)
- Microsoft Foundry

The setup required to begin is a Claude API key together with a working SDK or cURL.